A chat loop that pulls the text out of each Claude API reply and saves just that string loses every other content block. With beta compaction (automatic server-side summarization of older context) enabled, one of those lost blocks is required on subsequent requests: the `compaction` block. In Python, put the complete content into the history and extract the text separately for display.

```python
# History gets everything, including any compaction block
messages.append({"role": "assistant", "content": response.content})

# Display gets only the text
text = next(block.text for block in response.content if block.type == "text")
```